A DevOps engineer set up a callback endpoint for an agent and then noticed that subscriptions began arriving by webhook, although the server also offers streaming and polling. For one test subscription, he would rather poll while the endpoint is being rebuilt.

This is the usual behavior of client SDKs for MCP Events, the Model Context Protocol's Beta extension for subscribing to upstream events. An event type lists the delivery modes it supports, and SDKs typically choose among them in this order:

1. Webhook (`events/subscribe`), when the client has a callback endpoint.
2. Push (`events/stream`).
3. Poll (`events/poll`).

The order is a typical preference rather than a rule, and a client can override the choice per subscription. The engineer can select poll for the test subscription, provided its event type lists poll, and leave the other subscriptions on webhook.